**We run an eval harness that sends identical sampling settings to every model so the comparison stays fair. Adding Claude Sonnet 5.6 next week. Anything to watch for?**

Yes, watch those very settings. Sampling parameters, the options that adjust how a model picks its output tokens, can cause a request to Claude Sonnet 5.6 (`claude-sonnet-5-6`) to return a 400 error. A harness that attaches them to every call could therefore record failed requests for this model rather than scores. Compare your request template with the "Request requirements" part of the Sonnet 5.6 migration guide at https://platform.claude.com/docs/en/models/sonnet-5-6/migration-guide#request-requirements. Prefill and forced tool use can also return a 400 on Claude Sonnet 5.6, so check the harness for those two as well.